# Troubleshooting: the MCP Inspector does not match a tutorial's screenshots

**Applies to:** the MCP Inspector, the browser-based tester for Model Context Protocol (MCP) servers, when started from the Python MCP SDK with `mcp dev mcp_server.py`.

**Symptom:** A video or screenshot tells you to click a button that your browser does not show.

**Likely cause:** The material was recorded with version 1 of the Inspector, while `mcp dev` now starts version 2. The cases below map old instructions to the current interface.

**There is no "Connect" button.** Version 1 showed a status of "Disconnected" and a "Connect" button that started the MCP server. With version 2, find the card for your server and turn on its switch.

**"List Tools" is missing.** That click was needed in version 1 to display the tools a server provides. The Tools tab in version 2 lists them by itself, so skip the step.

**"Run Tool" cannot be found.** The button was renamed. Look for "Execute Tool" after selecting a tool and filling in its inputs.

**The tutorial describes a navigation bar.** In version 1, a bar appeared after connecting, with sections for Resources, Prompts, Tools and other server capabilities. Treat that as a description of version 1. For testing tools in either version, go to the Tools tab.

**Prerequisite to confirm:** Version 2 requires Node.js 22.19 or later. If a setup followed older material, compare the installed Node.js version with that minimum.

| Action | Version 1 | Version 2 |
|---|---|---|
| Start the server | "Connect" | Switch on the server's card |
| See the tools | "List Tools" | Listed without a button |
| Run a tool | "Run Tool" | "Execute Tool" |